# Review of a cleanup plan for designs and decks

A member of a Claude for Government organization is about to move to a new computer. He has made several designs and slide decks with Design and Slides, the beta feature of Claude Desktop (6.6395.0 or later, turned on by administrators) in which Claude creates them on request. His plan follows, with review comments.

> **Step 1.** Delete my old conversations. The decks are separate, so they're safe.

**Comment:** They aren't always safe. Read each confirmation before accepting it. If it is titled **Delete chat** or mentions artifacts, the designs and decks made in that conversation are deleted with it. In Claude Desktop 20.3155.0 or later, the ones you also changed in another conversation are excepted. With any other confirmation, the designs and decks stay on the **Artifacts** page.

> **Step 2.** Get rid of the draft posters I no longer need.

**Comment:** This doesn't require deleting a conversation. Click **Artifacts** in the sidebar, open the menu on the poster, select **Delete**, and confirm.

> **Step 3.** Make the zip file that moves my data, then open the decks on the new computer.

**Comment:** This step won't bring the decks along. Claude Desktop keeps designs and decks on your computer, so they are available only there, and the zip file leaves them out.

**Revised order:**

1. Export every design and deck you want to keep.
2. Delete unwanted drafts from the **Artifacts** page.
3. Delete conversations, checking each confirmation.
4. Make the zip file for the rest of your data.